Browser use and computer use can be connected to your own browser or desktop through SDK classes made for that purpose. Those classes are not documented for Claude Fable 5.2 or Claude Mythos 5.2 when the models are called on Amazon Bedrock. Anthropic's docs list neither model on Bedrock for them, so a project should not rely on the classes with that pairing of model and platform.